Ngozi trains new staff at a manufacturing company that runs Claude's desktop app through an outside provider. She has an onboarding session next week and would like Claude to draft the presentation, provided she can change it afterward.

That is now possible in beta. Organizations that run Claude Desktop version 4.16336.0 or later through a third-party provider can ask Claude for a design or slide deck and edit it. Her company already meets the third-party provider condition, so the remaining check is the version number. If her Claude Desktop is 4.16336.0 or newer, Ngozi can ask Claude for a slide deck for the session and then edit the result. She could request a design in the same way and edit that too. If the installed version is older than 4.16336.0, the app needs updating first.